Diego owns an internal package service at a software company. Claude Code tasks started by his colleagues have begun calling it from servers inside the network, and his stopgap is to let in anything from those servers' addresses. He wants the service to confirm which caller it is dealing with first.

The calls come from a Claude Code self-hosted environment, which runs cloud sessions on infrastructure the organization operates, so sessions reach internal services from inside the network. A session is one Claude Code task that a developer started. An organization's own services can verify a session's identity by validating the session token before granting access. Diego adds that validation to his service and grants access only once the session token checks out.

This applies to Team and Enterprise plans, where self-hosted environments are in public beta and off by default.